**Who Does What on FreshTrak: Roles at Mid-Ohio Food Collective**

FreshTrak, the pantry and food bank platform from Mid-Ohio Food Collective, is shaped by more people than its engineers. Anthropic's case study on the organization shows several roles and how Claude fits with each.

**Technical support.** One member of the support team shipped code for the first time by working with Claude through Slack. Her first pull request, a proposed code change submitted for review, was in production in under 12 hours.

**Business analysis.** After visiting a food bank, a business analyst talked with Claude in voice mode on his drive home. That conversation was the starting point for a working prototype completed over a single weekend.

**UI partners and customers.** The partners supply designs in Figma, and customer interviews supply requirements. The team combines both in Claude Design and is turning the result into one design system and a modern UI shared by every FreshTrak application. According to Mark Mollenkopf, Director of Software Engineering, converting Figma to a design system sped up work on the team's new application.

**Engineers and local program staff.** These two groups keep responsibility for state rules. A state adopting FreshTrak brings eligibility logic, reporting formats and consent language of its own, and Claude can implement them in code. The staff still hold the content expertise and the relationships with state agencies. Their duties are to interpret each requirement, to review every rule Claude implements against the guidance the state has issued, and to sign off before anything ships.